`claude_artifact_...` and `claude_artifact_version_...` are examples of the two identifiers on an artifact in the Claude Compliance API for Claude Enterprise chats. An artifact is a versioned document, such as code or Markdown, that the assistant generated or updated in a response.

```json
{
  "id": "claude_artifact_01HqRsTuVwXyZa2BcDeFgH4J",
  "version_id": "claude_artifact_version_01KmNpQrSt3UvWxYz5AbCdEfG",
  "title": "Dashboard Requirements Draft",
  "artifact_type": "text/markdown"
}
```

If a later assistant turn in the same chat revises this document, the new entry keeps the `id` and receives a different `version_id`.